Tool use with Claude's Messages API involves two handoffs: inputs generated by the model have to reach the matching tool, and the tool's result has to return to the model. A TypeScript developer can let the SDK handle both. After describing each tool's input with a JSON Schema or a Zod schema, the developer runs the tools through the Anthropic TypeScript SDK's beta method `client.beta.messages.toolRunner()`.